**`output_config.format` with thinking**

`output_config.format`, the Claude API field that makes Claude answer in JSON, works on requests that also use thinking. The response's text block contains the JSON and nothing else, with no room for explanation or working steps. Thinking is therefore the place where Claude works out the answer before the JSON appears in the text block.